**Troubleshooting waits and long-running work in Claude Code 2.1.271**

These entries describe behavior that arrived in Claude Code 2.1.271 on September 14, 2026. Run `claude --version` to see which version is installed.

**A Monitor watch ended on its own.** The release gave every watch made with the Monitor tool a deadline. The maximum was 30 minutes, or 10 minutes in single-prompt runs started with `-p`. Claude was notified so that it could re-arm the watch. This replaced the `persistent` option, which had no timeout.

**An MCP client aborts a silent command.** When Claude Code runs as an MCP server through `claude mcp serve`, a long command may print nothing for a while. Version 2.1.271 made a running tool call send a progress update every 30 seconds. Clients could then show that the call was still running, and idle timeouts no longer aborted it. If the problem occurs, check whether the installed version is older than 2.1.271.

**A prompt seems stuck before Claude responds.** Read the spinner. The release made it say, with elapsed time, when a SessionStart, UserPromptSubmit, PreToolUse or SessionEnd hook was running. For a prompt waiting on a SessionStart hook, pressing Esc canceled the prompt. The Esc behavior was announced for SessionStart hooks only.

**A dynamic workflow stopped making progress.** A dynamic workflow runs a task across several agents, so check whether the usage limit was reached. From 2.1.271, a workflow paused at the limit and continued automatically once the limit reset. Earlier versions dropped the affected agents.